`BotDelegate` is the C++ class at the center of the "Session Join Pattern" example for the Zoom Video SDK on Linux. The example belongs to the partner-built Zoom plugin for Claude in the anthropics/knowledge-work-plugins repository. The class is declared in the header `BotDelegate.h` and inherits publicly from `IZoomVideoSDKDelegate`. It receives session callbacks from the SDK by overriding that interface's virtual methods.

```cpp
class BotDelegate : public IZoomVideoSDKDelegate {
public:
    BotDelegate() : running_(true) {}
    virtual void onSessionJoin() override;
    // ...
};
```